Tendai, a threat analyst at a university, has to brief his director on how attackers use AI. He wants something grounded in published research, and his director also wants to hear what other security heads are doing about it.

Both questions match the announced content of Anthropic's webinar "The State of Cybersecurity: What Frontier AI Changes for Security Leaders," scheduled for Nov 5, 2026, 9:00–9:30 AM PT. Anthropic said its speakers would walk through what Anthropic's published threat research shows about how attackers use AI, and what security leaders are changing in their programs as a result. The first item on the webinar's list of takeaways read: "How attackers are using AI today, based on Anthropic’s published threat research." Riggs Goodman and Brett Andrews of Anthropic's Applied AI group were named as the featured speakers.